**Briefing for clinic supervisors: status of the Illinois deadline bands**

Anthropic's claude-for-legal GitHub repository includes Claude for Law School Clinics, a plugin for clinics where law students work under supervising professors. Its `/legal-clinic:deadlines` skill checks deadlines against plausibility bands, which are typical ranges for each kind of deadline. The Illinois bands live in `legal-clinic/references/plausibility-bands/IL.md`, and that file ships as a placeholder structure rather than a finished reference.

**What is asked of you.** The file addresses the supervisor directly: fill in the typical ranges and citations before relying on the plausibility checks for Illinois matters.

**What happens if you do not.** Until the file is filled in, each entry the skill accepts is tagged as follows, and the check is effectively off:

```
warnings: no-plausibility-band
```

**What is waiting to be completed.** The Illinois table consists of `[FILL IN]` rows for eleven deadline types: the answer to a complaint, the eviction response, the nonpayment notice, the lease-breach notice, security-deposit return under the Chicago RLTO, the small claims answer, the civil notice of appeal, three statutes of limitations (personal injury, written contract, oral contract), and an Illinois Human Rights Act lawsuit after an IDHR right-to-sue.

**What is already there.** A federal table is always loaded next to whichever state's table is in use. Its rows in the Illinois file already hold typical ranges, whereas the Illinois rows remain placeholders.

**How far to trust the citations.** Every citation in the file counts as `[model knowledge — verify]` unless someone has replaced it with a source retrieved through a connector or provided by the supervisor. That status covers the citations in the filled-in federal rows as well as the Illinois ones.